# Lecture notes: why the price of a Claude image stops rising

Claude models measure images in visual tokens, each a 28×28-pixel patch. More pixels mean more tokens, but only up to a ceiling set by the model's resolution tier.

**The two ceilings**

- Standard tier, covering models outside the Claude 4.7-and-later group (Claude Haiku 4.5, for example): 1,568 px on the long edge and 1,568 visual tokens.
- High-resolution tier, covering Claude 4.7 and later models (Claude Opus 5.6, for example): 2,576 px and 4,784 visual tokens. It switches on by itself, with no beta header and no client setting.

**The mechanism.** Going over either number causes a proportional downscale to the largest size the tier permits. There are exceptions: an image block's `transformations` field can request an error, and oversized screenshots or zoom images returned to the computer use and browser use toolsets are rejected.

**The plateau in numbers**

| Input | Claude Haiku 4.5 | Claude Opus 5.6 |
| --- | --- | --- |
| 1920x1080 px | 1456x819 px, 1,560 tokens | unchanged, 2,691 tokens |
| 2000x1500 px | 1269x952 px, 1,564 tokens | unchanged, 3,888 tokens |
| 3840x2160 px | 1456x819 px, 1,560 tokens | 2576x1449 px, 4,784 tokens |

On the standard tier, quadrupling the pixels from 1920x1080 to 3840x2160 adds no tokens at all.

**From tokens to dollars.** Multiply the token count by the model's input price. A 1000x1000 px image is 1,296 tokens on both tiers, so a thousand of them run about $1.30 USD on Claude Haiku 4.5 ($1 USD per million input tokens) and about $5.18 USD on Claude Opus 5.6 ($4 USD per million). A thousand 3840x2160 px images sit at the Claude Opus 5.6 token ceiling and cost about $19.14 USD.